**Q: I'm charting a Lanham Act trademark claim with the claim-chart skill in Anthropic's claude-for-legal repo. The mark has to be registered, right?**

Not for § 43(a). The skill's element templates, in the litigation-legal plugin, say that registration aids the claim but is not required under that section. Their baseline for trademark infringement under Lanham Act § 32 / § 43(a) (15 U.S.C. §§ 1114, 1125(a)) has three elements:

1. The plaintiff owns a valid, protectable mark.
2. The defendant used a similar mark in commerce.
3. Confusion among relevant consumers is likely.

The template warns that the multi-factor likelihood-of-confusion test varies by circuit, naming Sleekcraft, Polaroid and du Pont among others. Patent infringement is not charted from this template; it goes to the skill's patent mode.